**How do I turn on Owner access for a custom role, and who's allowed to do it?**

In a Claude Enterprise organization, Owner access (beta) is a permission that gives a custom role all the admin permissions of an Owner. Owners, Primary Owners, and custom roles with Identity & Access set to "Can manage" can turn it on.

1. Go to Organization settings > Roles.
2. Open the role you want to edit, or click "Add role" to create a new one.
3. On the Permissions tab, turn on Owner access.
4. Click "Save role."

The permission reaches only users whose role is set to "Custom" and who are in a group assigned to that role.